**Q: My guess is that "I need an agent that helps with code" is too thin a request for generating a Claude Code agent. Does the plugin-dev guidance agree?**

It does. The AI-Assisted Agent Generation Template in the plugin-dev plugin (anthropics/claude-plugins-official) uses that exact sentence as its example of a vague request. It sets this specific one beside it:

```
"I need an agent that reviews pull requests for type safety issues in TypeScript, checking for proper type annotations, avoiding 'any', and ensuring correct generic usage"
```

The specific version names what the agent examines (pull requests), the language (TypeScript), the concern (type safety) and three checks: proper type annotations, avoiding 'any', and correct generic usage. The contrast illustrates the template's tip "Be Specific in Your Request".